`tool_choice` of type `auto` is the Claude API default, and setting `disable_parallel_tool_use: true` inside it caps each response at one tool call. The cap is an upper limit only. Claude is not required to call anything, so a response may consist of plain text with no `tool_use` block (the content block that represents a tool call). Application code therefore handles two cases: a single call, or none.

```json
{"type": "auto", "disable_parallel_tool_use": true}
```